Tighter control is the goal for the developer of a campsite-reservation bot. He wants browsing inputs validated against their definitions, sample calls to guide Claude, and sandboxed scripts that can drive the browser in a loop. He tries all three on `browser_toolset_20260801`, and each request fails.

Those options exist for other tools on the Claude API, but client toolset entries (`browser_toolset_20260801` and `computer_toolset_20260801`) don't support them. Each of these returns an `invalid_request_error`:

- `strict: true`, which makes tool names and inputs follow the definitions,
- `input_examples`, which shows Claude example input objects,
- a code execution caller in `allowed_callers`, which is programmatic tool calling.

On these entries `allowed_callers` accepts only `["direct"]`. A valid entry drops the rest:

```json
{ "type": "browser_toolset_20260801", "allowed_callers": ["direct"] }
```